A hotel group's monthly report needs every Claude Managed Agents (beta) session that its concierge assistant has run. The Python script behind it has a `while True` loop that pulls a marker out of each response, stores it and calls again, and a new hire keeps breaking the exit condition.

The Anthropic Python SDK makes the loop unnecessary. Iterating a list result directly auto-paginates: the iterator follows the `next_page` cursor, the value that points to the following page. With `client` as the SDK client:

```python
for session in client.beta.sessions.list():
    print(session)
```

The TypeScript SDK works the same way and shares the method names. Iteration is forward-only, so going back a page means reading `prev_page` (currently available only on `GET /v1/sessions`) and passing it as `page` by hand. In the other SDKs, iterating the plain list result returns one page, and the auto-paginating iterator comes from a separate method.